**Q: Sample prompt for getting an implementation plan out of Claude?**

A: Thariq Shihipar of Anthropic gives this one in "A field guide to Claude Fable 5: Finding your unknowns" (July 6, 2026):

"Write an implementation plan in HTML, but lead with the decisions I'm most likely to tweak with: data model changes, new type interfaces, and anything user-facing. Bury the mechanical refactoring at the bottom, I trust you on that part."

The prompt sets the format, which is HTML, and the order. Decisions he expects to adjust go first: changes to the data model, new type interfaces and whatever users will see. Mechanical refactoring goes last because he trusts Claude with it.